**Bundle Domain as a term in Claude Tag errors and reference pages**

Bundle Domain is what the Claude Tag API reference and its error messages call a domain entry, meaning an allow or block entry in a Bundle. Three response fields identify one: `type` is always `bundle_domain`, `id` starts with `apr_`, and `bundle_id` gives the ID of the Bundle it belongs to. The Claude Tag API is in beta and is available only to Claude Enterprise organizations.